**Q: If `scheduled_task_id` is `null` on a remote session, is it safe to say no scheduled task touched it?**

No. In the Compliance API's remote session list (Claude Enterprise only), `scheduled_task_id` is `null` whenever no task is recorded, even if a Cowork scheduled task started or ran in that session. A run that continues an existing session also leaves the field unchanged.

When the field is set, it holds the ID (prefix `trig_`) of the task whose run started the session, for example `trig_01HnRsTuVwXyZaBcDeFgHjK7`. That task might no longer exist. The list endpoint has no `scheduled_task_id` filter, and no session field gives the task's name or schedule.